**Q: Where do the files go for single-cell-rna-qc in Claude Code?**

They go under `~/.claude/skills/` on your own computer. First download the ZIP file for the single-cell-rna-qc skill, which lets Claude perform quality control on single-cell RNA-seq data. Then unzip it into a new folder named `single-cell-rna-qc` inside `~/.claude/skills/`. When it's done correctly, the skill's SKILL.md file sits at exactly this path:

```
~/.claude/skills/single-cell-rna-qc/SKILL.md
```

Compare the result of your unzip against that path, including the folder name. After that, start Claude Code and run `/skills` to check that single-cell-rna-qc is listed.